Kofi is logged in over SSH to a fresh Linux VM and is about to run an installer as a dedicated service account through `sudo`. The account is `agent-proxy`, which runs the self-hosted Agent Proxy (public beta) for his company's self-hosted Claude Code runners.

One check comes before any command that begins with `sudo -u agent-proxy`. On the VM, he runs:

```bash
sudo -l
```

He looks for `use_pty` in the output. When it is listed, he can continue. When it is missing, he opens the sudo configuration with `visudo` and adds this line:

```
Defaults use_pty
```

Only after that does Kofi run commands as the proxy's account, such as installing its own copy of Claude Code with `sudo -u agent-proxy -H bash -c 'curl -fsSL https://claude.ai/install.sh | bash'` on Debian or Ubuntu.